**Checking a workspace's rate limits from a shell**

From a terminal, you can fetch a workspace's rate limits with two shell variables: one for the workspace ID and one for your API key. The request goes to `api.anthropic.com` with bearer authorization:

```bash
curl https://api.anthropic.com/v1/organizations/workspaces/$WORKSPACE_ID/rate_limits -H 'anthropic-version: 2026-10-21' -H "Authorization: Bearer $ANTHROPIC_API_KEY"
```

Sending `anthropic-version: 2026-10-21` is not required, since that header is optional. The operation this command invokes is the Claude API's List Workspace Rate Limits endpoint.